While testing a code-refactoring agent on Claude Opus 5.6, a developer notices an odd pattern. Brief remarks between tool calls, such as "Running the tests now," appear in the log, but longer explanations are missing and some blocks arrive blank.

This is the default behavior of `claude-opus-5-6` on the Messages API. Its `thinking` blocks are empty unless the request asks otherwise, which hides two things: the model's reasoning and its progress updates. A progress update is any text between tool calls that runs longer than a sentence or two. Shorter text remains in `text` blocks, which is why the brief remarks survive.

Summaries come from the `display` field of `thinking`. The value `"summarized"` covers progress updates and reasoning together. The beta value `"updates"` covers only progress updates and needs the `thinking-display-updates-2026-08-18` beta header.